**Q: How is the Research Desk workshop laid out, and which files will I be editing when?**

Anthropic's Research Desk workshop for Claude Managed Agents (anthropics/cwc-workshops) has six acts, four of which have numbered TODO stubs to fill in:

1. Say hello: TODO 1 (`src/lib/orchestrator.ts`) and TODO 2 (`src/app/api/desk/stream/route.ts`).
2. Staff the desk: TODOs 3 and 4, both in `src/lib/provision.ts`.
3. One company, done properly: TODO 5 in `src/lib/analysis.ts` and TODO 6 in `src/lib/sessions.ts`.
4. The desk's training manual: no TODO; you edit the skill and publish a version.
5. Talk to the head of research: TODO 7 in `src/lib/orchestrator.ts`.
6. The standing desk: no TODO.

That makes seven stubs in total, and `src/lib/orchestrator.ts` is edited in both Act 1 and Act 5.